"This didn't move the needle, here's what I'd try with more budget" is a legitimate conclusion after tuning a Claude-powered app on an eval, and it serves the developer better than a marginal gain presented as a success. Two signals call for it: overlapping confidence intervals between the baseline test score and the winner's test score, or a paired test across cases that fails to reach significance. Either one means the held-out delta is within noise of zero, and the `/claude-api hillclimb` final report recommends against merging.